`TryPickCanceled` and `TryPickExpired` are methods on the `Result` property of a result item from the Claude Message Batches API, in the Anthropic C# SDK. The first covers a request that was canceled, and the second covers a request that expired. They sit alongside `TryPickSucceeded` and `TryPickErrored`, which handle the successful and failed cases. The items themselves come from `client.Messages.Batches.ResultsStreaming(batch.ID)`, and each one exposes these methods through `item.Result`.